A study group is stuck on a well-known constitutional decision. Two members have read it to stand for different things, and a third suspects their professor has a view of his own. They need to know which reading belongs in their notes.

When a case has famous but contested interpretations, the case-brief skill in the law-student plugin (anthropics/claude-for-legal on GitHub) tells Claude to give the majority reading and attach this flag:

```
[VERIFY: check your casebook and professor's framing]
```

The tag sends the students back to their own course materials before they adopt the reading. This rule is part of the skill's confidence discipline: briefs state holdings, rules and reasoning, and the skill says that getting them wrong turns an outline into a false map.